What does the employment-legal plugin actually keep track of once it's set up?

The employment-legal plugin, part of the anthropics/claude-for-legal GitHub repository, describes itself during its cold-start-interview skill (the first-run setup conversation) as maintaining three things. The first is your practice profile, which holds your jurisdictional footprint, your termination flags and your handbook references. The second is a leave register with deadline alerts. The third is an investigation case file structure. Claude is told to give this orientation as one paragraph, in its own voice, after you choose between the quick and the full setup path.